**Q: What can I do with the threads of a Managed Agents session from TypeScript? I was hoping to create, edit and delete them.**

The Anthropic TypeScript SDK gives `client.beta.sessions.threads` three methods, and create, update and delete are not among them. For a beta Managed Agents session you can list, retrieve and archive threads:

```ts
// GET /v1/sessions/{session_id}/threads
client.beta.sessions.threads.list(sessionID, { ...params })

// GET /v1/sessions/{session_id}/threads/{thread_id}
client.beta.sessions.threads.retrieve(threadID, { ...params })

// POST /v1/sessions/{session_id}/threads/{thread_id}/archive
client.beta.sessions.threads.archive(threadID, { ...params })
```

`list` takes the session ID first and returns `BetaManagedAgentsSessionThreadsPageCursor`. `retrieve` and `archive` take the thread ID first, and each returns a `BetaManagedAgentsSessionThread`.